A route name such as `docs` on a Claude Enterprise MCP tunnel becomes known to Anthropic at connection time. The same report includes the tunnel's ID, the proxy and client versions, and, for Helm deployments, the chart version. The component that transmits this data is the tunnel client, which makes the outbound TLS connection from the organization's network.